**Q: I figured Claude has to read my inbox and texts to draft replies on Android. What access am I giving it?**

None of that. Claude for Android does not read your existing messages or emails; it only creates new content. Drafting also requires no permissions, because Claude hands the draft to your messaging or email app through Android's sharing system.

In practice, you ask for something like "Draft an email to my supervisor about the project update," and Claude shows a preview. Tapping the card opens your app with the content pre-filled, and you review and send it yourself. Since Claude can't see the message you're replying to in that app, include the details it needs in your request. This works on all Claude plans.